**When I group Claude token usage by a `tags.claude_apps[...]` key, whose value shows up: the chat's or the Project's?**

That depends on whether the usage belongs to a claude.ai Project. On the Claude API's beta `GET /v1/organizations/analytics/usage` endpoint, usage with no `claude_project_id` shows the value from the chat or session. Usage that has a `claude_project_id` shows the Project's value, and if the Project has no value for that key, the result is null.

```
group_by[]=tags.claude_apps[cost_code]
```

One case isn't guaranteed either way: a value set on a chat or session while it's in that Project may or may not count. For work that happens inside Projects, set the tag on the Project itself so your report doesn't depend on that case.